**Null values and arbitrary JSON in Java request params**

A Java developer who wanted to give a top-level body param an arbitrary JSON value, or to hand a nullable field either null or an optional, gained both abilities on January 14, 2025. Getters returning the `JsonField` of a body param were exposed that day too. The release of the Anthropic Java SDK (anthropic-sdk-java) that carried these client features was 0.1.0-alpha.7.